**Q: What goes at the very top of `main.go` for the Go MCP weather server? I keep guessing at the imports.**

A: The file for the Model Context Protocol (MCP) weather server is `package main`. It imports eight standard library packages plus the MCP Go SDK, then defines two constants:

```go
package main

import (
	"cmp"
	"context"
	"encoding/json"
	"fmt"
	"io"
	"log"
	"net/http"
	"strings"

	"github.com/modelcontextprotocol/go-sdk/mcp"
)

const (
	NWSAPIBase = "https://api.weather.gov"
	UserAgent  = "weather-app/1.0"
)
```

`NWSAPIBase` is the base URL of the National Weather Service API, where the server gets its alerts and forecasts. `UserAgent` is the value the server sends in the `User-Agent` header on those requests. The data structures, helper functions and tool handlers come after this block.